**Briefing for an engineering lead: should the team build on fallback credit?**

**What it is.** Fallback credit is a Claude Messages API feature for retrying a refused request on another model at lower cost. The refused response includes a token in `stop_details.fallback_credit_token`. When the retry sends that value in its `fallback_credit_token` parameter, the bill is calculated as though the fallback model had held the conversation all along. The token can also let the fallback model complete an answer that was cut off partway.

**When engineering time is justified.** Writing redemption code makes sense if the team owns its retry logic after refusals, if it caches long system prompts or conversations, or if it wants the second model to carry on with an answer instead of beginning again. A team with no custom logic should pick server-side fallback or client-side fallback, since each one applies the credit automatically.

**Maturity.** The feature is in beta on every platform that offers it, and both the first request and the retry need `fallback-credit-2026-07-01`.

**Where it runs.** The platforms are the Claude API, Microsoft Foundry, Claude Platform on AWS, Amazon Bedrock, Amazon Bedrock (bedrock-runtime), Claude Models on Google Cloud (Anthropic managed) and Claude Models on Google Cloud (Google managed). On Amazon Bedrock and the Google managed offering, workspaces do not exist, and the token is tied to the identity of the caller.

**Which models support it.** The Sonnet models are `claude-sonnet-5-5` and `claude-sonnet-5-6`. The Opus models are `claude-opus-5`, `claude-opus-5-5` and `claude-opus-5-6`. The Mythos models are `claude-mythos-5-1` and `claude-mythos-5-2`. The Fable models are `claude-fable-5`, `claude-fable-5-1` and `claude-fable-5-2`.